The dedicated Zoom Docs MCP server has its own expected tools in the zoom-mcp runbook, the preflight checklist of the partner-built Zoom plugin for Claude. According to that runbook, a client connected to this server should be able to see `create_file_with_content` and `get_file_content`. Confirming that both names are visible is part of the runbook's tool discovery check.